**Am I right that TinyFish for Claude can keep watching a page over time and alert me when it changes?**

That's right. The TinyFish plugin for Claude monitors websites for changes. You set up a recurring monitor, and its target can be either a web page or a search topic. The Claude marketplace listing gives four purposes for these monitors: price tracking, change detection, content updates, and alerts when something new appears. So a monitor can follow the price on a product page, or it can follow a search topic and alert you when something new turns up.